Operators at a game studio translate thousands of dialogue lines with a bulk Claude job. Their log prints only "still running," and producers keep asking how many lines remain and how many failed.

The numbers are already on the batch object in the Message Batches API, which processes Messages API requests asynchronously. A retrieved batch has `request_counts`, with fields such as `processing`, `succeeded` and `errored`. In the Python SDK, with `message_batch` returned by the create call:

```python
import time

while True:
    batch = client.messages.batches.retrieve(message_batch.id)
    if batch.processing_status == "ended":
        break
    print(f"processing: {batch.request_counts.processing}")
    time.sleep(60)

print(f"Succeeded: {batch.request_counts.succeeded}")
print(f"Errored: {batch.request_counts.errored}")
```

During the wait, `request_counts.processing` serves as the progress figure. After the batch ends, `succeeded` and `errored` give producers a summary of how the translation requests turned out.